**From test to confirmed fix: a walkthrough of the Horizon3 NodeZero plugin for Claude**

The Horizon3 NodeZero plugin connects Claude to NodeZero pentests (penetration tests, which probe systems for weaknesses that can be exploited). The capabilities described in its Claude marketplace listing can be arranged as four stages of work.

**Stage 1: get results.** A user either launches a NodeZero autonomous pentest or searches the results of pentests that ran earlier. The plugin supports both.

**Stage 2: analyze.** Previous pentest results can be analyzed as well as searched. According to the listing, the plugin gives access to exploitability data and proof-of-exploit context, which concern whether a weakness can be exploited and the evidence for it.

**Stage 3: prioritize.** The listing states the purpose of that data and context: to "prioritize what actually matters."

**Stage 4: verify.** After a remediation (a fix) has been made, the user validates it by running verification tests.

The plugin provides seven tools, which fall into three groups by name. Three have GraphQL, a query language for APIs, in their names:

- `fetch_h3_graphql_docs`
- `run_h3_graphql_query`
- `run_h3_graphql_request`

Three more begin with `get_`:

- `get_h3_terminology`
- `get_pentest_details`
- `get_vulnerability_details`

The seventh tool is `setup_pentest_scope`.